`caps.effort.max.supported` tells Python code whether a Claude model supports the effort level `max`, where `caps` is the `capabilities` object from the Claude Models API. Each effort level has its own entry under `capabilities.effort`, so `low`, `medium` and `high` are checked the same way. The guard below is needed because `capabilities` can be `None` in the Anthropic Python SDK:

```python
m = client.models.retrieve("claude-opus-4-8")
if caps := m.capabilities:
    caps.effort.max.supported
    caps.effort.low.supported
```